**The `anthropic_api_key` and `claude_code_oauth_token` inputs**

`anthropic_api_key` and `claude_code_oauth_token` are inputs of the Claude Code GitHub Action, set in workflow files, that receive the authentication secret. The input has to match the kind of credential. `anthropic_api_key` takes a Claude API key, and `claude_code_oauth_token` takes an OAuth token for a Claude subscription. A workflow that uses the OAuth token contains this line:

```yaml
claude_code_oauth_token: ${{ secrets.CLAUDE_CODE_OAUTH_TOKEN }}
```